**My agent is partway through a task and I want to hand it another tool. Can I update the session while it works?**

Not while it's running. A Claude Managed Agents (beta) session must have the status `idle`, meaning the agent has stopped and awaits input, before `sessions.update()` can change its tools or MCP servers. For a session in the `running` status, interrupt it first and then send the update.

Take care if the agent uses async tools. In that case `running` can mean that the agent is doing nothing except waiting for a call, and an interrupt ends that work. Before interrupting a session that seems quiet, consider whether an async call is outstanding and whether you can afford to end it.